Approvals granted by a hook, a rule, or a permission mode are counted along with other approvals when the Claude Console measures how often Claude Code's changes are allowed. The measure covers permission decisions for three tools: Edit, Write, and NotebookEdit. Expressed as the percentage of those decisions that were approvals, it appears on the Console's Claude Code dashboard for API customers as **Suggestion accept rate**.